**Why a plugin's MCP server may not match the Claude Code allowlist**

When a Claude Code plugin's local MCP server stays stopped although it's listed in the Enterprise Admin Console's **Claude Code** JSON, the path is worth checking. Writing it with `${CLAUDE_PLUGIN_ROOT}` never matches. A plugin update also makes an entry stale, since the version is part of the path. The working form spells out the whole path to the plugin's folder, by default inside the developer's home folder: start with `${HOME}` on macOS and Linux, or, on Windows, use forward slashes and `C:/Users/${USERNAME}` when the home folder has exactly that name. This path belongs in the server's `serverCommand` entry under `allowedMcpServers`.